Both content and selected metadata of a plugin version can be encrypted with a key that the organization manages. On the content side are the version's files, which the Plugins API delivers as an archive download. On the metadata side are exactly five fields, namely `components`, `release_notes`, `description`, `display_name`, and `manifest_version`. This applies to Claude Enterprise organizations that use a customer-managed encryption key, which is the key that encrypts both parts.